The kitty keyboard query was the test behind a keyboard improvement in Claude Code 2.1.269, released on September 11, 2026. Terminals that answer this query got Shift+Enter and Ctrl+Shift shortcuts in Claude Code. The improvement targeted use over SSH and terminals that Claude Code does not recognize, and foot and Alacritty 0.16+ were named as examples of terminals that answer.